**Adding the official marketplace before installing skill-creator**

Claude Code can't install the skill-creator plugin while the official marketplace is missing from your setup. Adding it takes one command at the Claude Code prompt, `/plugin marketplace add anthropics/claude-plugins-official`, after which you run `/plugin install skill-creator@claude-plugins-official` again. This is the fix to apply when the failed install reports `Marketplace "claude-plugins-official" not found`. A message saying that the plugin wasn't found within the marketplace is a different error with a different fix.